A project dashboard written in PHP has a button that asks Claude, through an existing session, to go over the team's open issues. The developer wants to send that instruction and have it show up under the dashboard's own trace for the button click.

In the Anthropic PHP SDK, a user message goes to a session through `$client->beta->sessions->events->send()`, which lives in the beta namespace. It takes the session ID and an `events` list holding a `user.message` event. Making the call while one of the dashboard's OpenTelemetry spans (records of traced operations) is active connects it to that trace:

```php
$span = $tracer->spanBuilder('summarize_issues')->startSpan();
$scope = $span->activate();

try {
    $client->beta->sessions->events->send(
        $session->id,
        events: [[
            'type' => 'user.message',
            'content' => [['type' => 'text', 'text' => 'Summarize the open issues']],
        ]],
    );
} finally {
    $scope->detach();
    $span->end();
}
```

The tracer is obtained with `Globals::tracerProvider()->getTracer('my-service')` from `OpenTelemetry\API\Globals`.